At a video game studio, Tomasz is planning a Claude Enterprise rollout. He has drawn two charts on the whiteboard: one sorting staff for Claude Code and a second sorting the same staff for Cowork. He expects to maintain both and keep them in step.

One chart is enough. A Claude Enterprise organization builds a single group structure, where a group is a named set of members, and that structure spans every surface the contract covers. Surfaces are the Claude products members work in, such as Cowork and Claude Code. The role attached to a group, meaning its set of permissions, applies across each of these surfaces, so what the role grants in one product doesn't have to be remade for the next. Tomasz merges his charts into one list of groups, attaches a role to each, and uses that structure for both products.